**"Best Practices for Authentication" in the Claude Code Action setup guide**

"Best Practices for Authentication" is a list in the Claude Code Action setup guide (`docs/setup.md`, anthropics/claude-code-action). Four of its recommendations cover how credentials are handled:

- Always use `${{ secrets.ANTHROPIC_API_KEY }}` or `${{ secrets.CLAUDE_CODE_OAUTH_TOKEN }}` in workflows.
- Never commit API keys or tokens to version control.
- Rotate API keys and tokens regularly.
- Use environment secrets for organization-wide access.